**Q: The plugin-dev command-development skill looks huge. Does Claude read all of it every time the skill is used?**

Not according to the skill's README, which says that Claude loads the references and examples as needed based on the task. The skill, part of the plugin-dev toolkit for Claude Code, is organized by progressive disclosure, which here means three layers of content. The first layer is SKILL.md, at ~2,470 words, containing core concepts, common patterns and an overview of plugin features. Detailed specifications sit in the second layer, the references, which come to ~13,500 words in total. The third layer is the examples, ~6,000 words in total of complete working slash commands.